**Review of a draft pull request description for an MCP repository**

A contributor prepared this text for a pull request to an official Model Context Protocol (MCP) SDK repository and asked a colleague to review it before posting.

```
Fixes a security hole in request handling; exploit steps below.
Written with help from an AI assistant.
Also updates the getting-started guide.
Where do I sign over my copyright?
```

**Line 1: do not post this.** A pull request is public, and MCP security issues must stay out of public issues, discussions and pull requests. Move the finding to a private advisory at `github.com/modelcontextprotocol/<repo>/security/advisories/new`, using the affected repository's name. The specification repository and every official SDK and project repository have private vulnerability reporting enabled, so this SDK accepts one.

**Line 2: check the rules first.** The project's AI Contribution Policy sets out the rules for using AI when contributing. Read it before submitting work that was produced this way.

**Line 3: two licenses are in play.** Your code change, like any code or specification contribution, is made under the Apache License 2.0. Other documentation, such as the guide, is contributed under CC-BY-4.0.

**Line 4: remove the question.** MCP contributions involve no copyright assignment. The General Project Policies are the governing text if you need the exact terms.

**General remark.** Moving the conversation elsewhere changes none of this. The project's policies cover every repository under the `modelcontextprotocol` organization, and they apply equally on Discord and in meetings.